**Simple rule idea for Inference hooks: no blocked Purview label found means allow the upload. Any problem with that?**

Yes. Don't allow a file only because no label was found. A Microsoft Purview sensitivity label is just text in the file, and anyone who can edit the file can change or remove it before uploading. A label rule on your AI security server therefore catches mistakes, such as a member attaching a labeled document by accident, but it doesn't stop a member who sets out to get around it. Missing labels have other causes too: the `labels` list in a `found` file frame can be empty or incomplete. These label checks belong to the file checks beta of Inference hooks, available to Claude Enterprise organizations.